Olga's release check for Claude Code parses its input with `jq`. A reviewer asks what the check does on a laptop where `jq` is missing, or where another program with that name comes first on PATH.

Her check is a `PreToolUse` hook, a script that runs before a tool call, and in such a script exit code 2 blocks the call. That lets the gate stop the release when its own tooling breaks:

```bash
jq=/usr/bin/jq
fail() {
  echo "Release gate: jq failed, so this release is blocked. Tell the platform team." >&2
  exit 2
}
input=$(cat)
tool=$("$jq" -r '.tool_name' <<<"$input") || fail
```

Calling `jq` by the absolute path `/usr/bin/jq` means a `jq` earlier on PATH is never used. If `jq` is missing or exits with an error, `fail` writes its message to stderr and exits 2. Olga adds `|| fail` to each parsing line.